**Working-code examples in zoom-meeting-sdk-windows**

The zoom-meeting-sdk-windows skill of the partner-built Zoom plugin lists nine examples with complete working code for the Zoom Meeting SDK for Windows. They cover JWT authentication; raw video capture with YUV420, including recording vs streaming; SDK-rendered video containers for a custom UI; creating, managing and joining breakout rooms; chat messages with rich formatting; live transcription and closed captions; local MP4 recording with a permission flow; screen share raw data capture; and sending raw data as a virtual camera, microphone or share.